An online tutoring company deployed the containers that connect Claude to its lesson database and hasn't looked at them since. Nobody knows exactly which image version is running, and logs are read only after a teacher complains.

Operating MCP tunnels on Claude Platform (in research preview) calls for ongoing upkeep on both fronts. For images, the team should track new releases of the tunnel proxy so that it stays updated, and pin images by SHA-256 digest, which names the exact image in use.

For logs, the team should monitor what the tunnel stack emits and set alerts on three things: warnings, errors and unusual traffic patterns. In practice the tutoring company adds digests to its image references, assigns someone to follow proxy releases, and routes the stack's logs into its alerting.